**Which MCP SDK got 2020-12 schemas from Pydantic?**

Pydantic produces JSON Schema in the 2020-12 dialect by default when a schema is generated with `.model_json_schema()`. That default mattered when the Model Context Protocol (MCP) chose 2020-12 as the dialect assumed for embedded schemas, such as a tool's `inputSchema`, that carry no `$schema` field. One SDK relied on Pydantic to generate its schemas and was therefore reported as compatible already: the MCP Python SDK. The report comes from SEP-1613, an MCP proposal created 2025-10-06 that reached Final status.